**Q: Writing a test for a rule in the Anthropic Java SDK's detekt module. The rule needs type resolution. Which file, which helper?**

Put the test in `AnthropicRulesTest.kt`, which is where tests for `anthropic-java-detekt-rules` go in the anthropics/anthropic-sdk-java repository. For a rule annotated with `@RequiresTypeResolution`, use `compileAndLintWithContext(env, ...)` in that test. Then run the module's unit tests:

```bash
./gradlew :anthropic-java-detekt-rules:test
```

The test is the last of the five steps for adding a custom detekt rule to the module. After it, run `./scripts/detekt-baseline` and commit the regenerated `config/detekt/baseline-*.xml` files.